**Front end or back end: who receives the ID token in Sign in with Claude?**

*I expected to parse it in browser code on the callback page.*

Your back end gets it, directly from `auth.claude.com`. The browser's part ends earlier. It clicks the button, follows your server's redirect, lets the user sign in and approve the app at `auth.claude.com`, and then delivers a callback to your back end. That callback holds a code, `state`, and `iss` (the sign-in's issuer), not a token.

Your server takes over from there. It checks `state` and `iss`, sends the code and the PKCE code verifier to `auth.claude.com`, and receives the ID token as the reply. Finally, it validates the token and creates or links the account. This flow is in beta, and its behavior can change.